To fix a crash in a restaurant chain's menu-translation service, a developer added an early exit: if the details object is empty, call the turn fine and return. The crashes stopped, but some declined translations began to slip through as successes.

The service runs on Claude Managed Agents, where `stop_details` is `null` on every turn that wasn't refused. Reading `stop_details.type` without a guard fails on those ordinary turns, which explains the crash. The early exit went too far, though: `stop_reason.type` can be the only sign of a refusal, so a `null` in `stop_details` doesn't prove that the turn went through. This Python function takes both values from the `session.status_idle` event:

```python
def refused(stop_reason, stop_details):
    if stop_reason["type"] == "refusal":
        return True
    if stop_details is None:
        return False
    return stop_details["type"] == "refusal"
```

It tests `stop_reason.type` first, then handles the `null`.